**Detecting refusals from a session's events**

Code that tracks refusals in a Claude Managed Agents (beta) session with async tools will see gaps and repeats. A working script delays the report, because it comes only when the thread idles, and a message that the agent reads first suppresses it. A refusal with neither category nor explanation shows on a `requires_action` idle event but not on an `end_turn` one. Until the next model request, the same refusal may show again on further idle events and shouldn't be tallied as new. The field to read is `stop_details`, named `StopDetails` in C# and Go and `stopDetails` in Java and PHP.